**Output and installation rules for the Box client secret helper script**

The client secret helper script gives Claude Desktop on third-party inference the OAuth client secret for Box's MCP server. Its stdout must contain the secret as one JSON object and nothing else:

```json
{"clientSecret": "…"}
```

Every device that uses the Box connector needs the script installed. Admins distribute it through their device management and place it in a folder that only administrators can change.